An online comics archive occasionally needs PDF pages rendered as images for previews. The developer has notes on a faster rendering library but hesitates to add them to Claude's everyday PDF instructions, where most requests would never use them.

An Agent Skill can bundle a reference file for material that the main instructions in `SKILL.md` do not cover, and Claude loads it only when needed. In Anthropic's PDF Skill example, `pdf/reference.md` plays this role. It holds advanced PDF processing features, detailed examples and additional libraries. One of them is `pypdfium2`, a Python binding for PDFium, Chromium's PDF library, described there as excellent for fast PDF rendering and image generation.

The archive's developer puts the rendering notes in a `reference.md` beside `SKILL.md`. A sentence in the overview then tells Claude to see `./reference.md` for advanced features and detailed examples.